The `tabular-review` skill in the `corporate-legal` plugin of Anthropic's `claude-for-legal` repository says plainly that it is not a replacement for a human reading the document. Each cell it produces in the review table is a "lead that needs verification", not a finding. According to the skill, the output is designed to make that verification fast, not to let the reviewer skip it.